A rooftop solar installer's website chat can repeat the brochure word for word, but homeowners keep asking what panels would cost for their own roof, and that number lives in the company's estimating system.

Client-side tool use on the Claude API fits this gap, because it lets Claude take actions and retrieve information dynamically. The developer describes a tool, such as an estimate calculator, and sends the description with each request. Claude then picks the tool and specifies the arguments.

The definition computes nothing. It only signals to the application that a tool should be used with the arguments Claude chose, so the installer's own code must call the estimating system and send back the answer. Anthropic's Python car insurance chatbot, built on `claude-opus-5-6`, works this way: the `get_quote` definition goes to Claude, and a separate Python function named `get_quote` produces the monthly premium.